When is it time to send the first test request for an Enterprise Frontier Safeguards (EFS) customer offering on Claude Platform? A company should hold off until it has either onboarded a first customer or set up a single user profile that covers its entire application, and until Anthropic has signed off on the result. The milestone to wait for is Anthropic's approval of the company's first user profile.